Every new kind of request to a conference-planning agent means another edit to the developer's dispatcher script, which matches keywords and decides whether a venue helper, a travel helper or a catering helper gets the job. Mixed requests often reach the wrong one.

Claude's latest models can make that decision themselves. They orchestrate subagents (specialized helper agents that take on delegated work) natively, recognizing when a task would benefit from delegation and handing it off proactively, with no explicit instruction.

To use this, the developer makes each helper available as a well-defined subagent tool and describes it in the tool definitions. Then Claude is left to delegate as the request demands.

Overuse is worth watching for. Claude Opus 4.6 has a strong tendency to use subagents where a direct approach would do, and Claude Opus 5 delegates more readily than prior models.